**An empty `new Client()` in a tracing setup looks like a bug. Is it?**

*Reading a PHP script that prints Claude spans to the console. It builds a tracer provider, yet the Anthropic client gets no arguments at all. Typo?*

That's intentional. In the Anthropic PHP SDK's console-tracing setup, the OpenTelemetry tracer provider is registered globally with `buildAndRegisterGlobal()`, and the client (class `Anthropic\Client`) is then created bare. Naming a provider on the client is a separate choice, for when that client should use a specific one.

```php
use Anthropic\Client;

// After global registration
$client = new Client();

// With a specific tracer provider
$client = new Client(openTelemetry: ['tracerProvider' => $tracerProvider]);
```

For the bare form, check that the global registration runs before the first call that should be traced. For the second form, `tracerProvider` is a top-level key of the `openTelemetry` option.